**Q: Part of our site sits behind a CAPTCHA. Will Anthropic's crawler try to solve it or get around it?**

It will not. Anthropic's bots, which are ClaudeBot, Claude-User and Claude-SearchBot, respect anti-circumvention technologies. CAPTCHAs are the example Anthropic gives: it will not attempt to bypass them on the sites it crawls.

This commitment is one of Anthropic's stated principles for collecting web data, alongside being transparent about which bots it uses, avoiding intrusive or disruptive crawling, and honoring robots.txt directives. If what you want is an actual opt-out from crawling by Anthropic's bots, make that change in your robots.txt file, since opting out requires modifying it.